Attaching a memory store to a session in Claude Managed Agents (beta) counts as a session call, not a memory store call. It therefore still uses the `managed-agents-2026-04-01` beta header, which the Anthropic SDK sets automatically on `client.beta.sessions.*`. The `agent-memory-2026-07-22` header replaces it only on memory store endpoints themselves.